Kwame writes onboarding notes for new engineers and dislikes instructions of the "select this, then select that" kind. He wants lines that a new hire can paste into Claude Code to get Anthropic's packaged task instructions installed.

The anthropics/skills repository supports that. It holds Anthropic's skills for Claude, which are folders of instructions, scripts and resources loaded dynamically for specialized tasks. Its README first has users register the repository as a Claude Code Plugin marketplace:

```
/plugin marketplace add anthropics/skills
```

Then, as an alternative to the `Browse and install plugins` menu, either of the two plugins can be installed directly:

```
/plugin install document-skills@anthropic-agent-skills
/plugin install example-skills@anthropic-agent-skills
```

The first line installs `document-skills` and the second installs `example-skills`. In both, the part after the `@` is `anthropic-agent-skills`, the same name that appears in the menu route. Kwame can list whichever line his team needs.